Error codes in SEP-3415, the Model Context Protocol (MCP) Events Extension (created 2026-10-05, status Final), are five general-purpose codes that carry their specifics in a typed `data` discriminator, alongside the base `InvalidParams`. Static request errors fold into `InvalidParams`. The five replaced an earlier draft's seven event-scoped codes, which included `EventNotFound`, `TooManySubscriptions` and `SubscriptionNotFound`. Clients tell cases apart by code, by method or by `data`. Whether to allocate new codes at all, or fold them into `InvalidParams`, remained an open question in the proposal.